A consultant has two Zoom projects on his desk. An accounting firm wants a backend script that works with its own Zoom account. A scheduling startup wants its product to act in Zoom for the customers who sign up. He wonders whether one kind of app serves both.

The decision guide in the App Types reference of the partner-built Zoom plugin for Claude (Anthropic's knowledge-work-plugins repository) separates the two cases:

| Need | App Type |
|---|---|
| Call APIs for your account (backend) | Server-to-Server OAuth |
| Call APIs on behalf of users | General App (Admin or User OAuth) |

The accounting firm gets Server-to-Server OAuth, which accesses the firm's own data with no user authorization. The startup gets a General App. It then chooses Admin OAuth, authorized for an entire account or specific users, or User OAuth, where users authorize only themselves.